**`Gateway login is configured in managed settings, but this Claude Code build does not include Cloud gateway support.`**

Claude Code prints this message at startup when the administrator-deployed managed settings call for signing in through a Claude apps gateway and the installed build is older than gateway support. The build is the cause, so the remedy is on the developer's side: update Claude Code to a release that includes Cloud gateway support.